`slack_workspace` is the label that a setting's source carries in the Claude Tag API (beta, Claude Enterprise organizations only) even when the value didn't come from a workspace. An owner can store settings on a Slack Enterprise Grid itself, the company-wide group of workspaces, and channels stored under the Grid's ID inherit them. Their source still reads `slack_workspace`, yet Get Slack Workspace answers `404` when given that source's ID. The place to view these Grid-level settings is claude.ai.